**My shop's opening times are changing. Can I fix what shows on Google from Claude, or do I need to do that somewhere else?**

The Windsor.ai for Social Media plugin can make that change from Claude, according to its Claude marketplace listing. The listing says that the plugin can "update Google Business Profile hours and listing details." Google Business Profile is the business's listing on Google, so both the opening hours and other listing details are in scope. The plugin works through Windsor.ai. For the same profile, the listing also says that it publishes local posts, and it can reply to Google reviews.